**New work under a different project ID**

A Claude Enterprise team tagged its classic claude.ai project with `cost_code`, using the `claude_proj_` ID, and later finds that new work runs in a project with another ID. The cause is an upgrade to the new projects experience, where a project is one ongoing conversation. New work moves to the upgraded project, which is identified separately. Anyone building on project tags with the beta Admin API should expect this after an upgrade.